**Two paths to Default on Team and Enterprise**

Web onboarding for Claude Code on a Team or Enterprise plan varies by organization. Some users find that claude.ai/code has made the **Default** cloud environment on their behalf. Others are asked to make their first environment themselves, and they end up with an identical **Default** by leaving the prefilled values alone and pressing **Create & finish**. That prompt is the form titled **Create your first cloud environment**.